After upgrading to a Claude SDK release that has dropped the `skills-2025-10-02` header, such as TypeScript SDK 0.122.0, the name `BetaSkill` means the Agent Skill resource itself, like the non-beta `Skill`. Code that used it for the container reference in beta Messages types needs a new name. That reference still has these fields:

```json
{"type": "custom", "skill_id": "skill_01AbCdEfGhIjKlMnOpQrStUv", "version": "latest"}
```

Its type, mirroring the non-beta `ContainerSkill`, is now `BetaContainerSkill`.